**Pre-launch checklist for an agent that uses Claude context editing**

Work through these items before shipping an agent that relies on context editing, the Claude Platform feature that selectively clears tool results and thinking blocks from a growing conversation.

- [ ] **The beta header is sent.** Context editing is in beta, and requests enable it with `context-management-2025-06-27`. In the Python SDK, the header is passed as `betas=["context-management-2025-06-27"]` to `client.beta.messages.create`.

- [ ] **The target platform is supported.** The feature is available, as a beta in each case, on these platforms:
  - Claude API
  - Amazon Bedrock, including bedrock-runtime
  - Claude Platform on AWS
  - Claude Models on Google Cloud (Anthropic managed)
  - Claude Models on Google Cloud (Google managed)
  - Microsoft Foundry

- [ ] **Data retention status is understood.** Context editing is eligible for zero data retention (ZDR), although restrictions apply to Covered Models. Both kinds of context edit, tool use clearing and thinking clearing, are applied in real time.

- [ ] **Async tool calls are accounted for.** With async tools, an application can answer a tool call with `status: "running"`. The tool result clearing strategy, `clear_tool_uses_20250919`, leaves such a call in place permanently, together with all of its results, including after the call has finished. Token estimates should include these calls, because their tokens stay in the prompt.

- [ ] **Counts exclude those calls.** A call answered with `status: "running"` adds nothing to the count for the strategy's `keep` option or for a `trigger` expressed in `tool_uses`.